**Consolidating fragmented agent memory**

When a Claude Managed Agents memory store (beta) holds fragmented content and is approaching its 10,000-memory limit, the material can be condensed into a brand-new store while the existing one stays unmodified. Sessions are then moved to that output store, after which the old store is archived or deleted. The mechanism that performs this consolidation is called a dreaming session.